**Q: All our tests passed with zero errors after swapping Claude Sonnet 4.6 for Claude Sonnet 5.6. So the requests run with the same settings as before, right?**

Not if they leave the effort level unset. A Messages API request with no effort level runs at the model's default, and that default is `medium` on Claude Sonnet 5.6. It was `high` on Claude Sonnet 4.6, and also on Claude Sonnet 5 and Claude Sonnet 5.5.

The request still succeeds, so a test suite that only looks for errors won't flag the drop. You have two options. Set the effort level to `high` explicitly to stay where you were, or test several effort levels on your own workload and choose one.